A finance partner is drafting next year's budget for an AI tool and wonders how quickly seat counts can grow after a launch. She is also curious whether people outside engineering end up building things that colleagues reuse.

Jamf's Claude Enterprise rollout offers figures for both questions, as reported in Anthropic's case study of the Apple device management company. Jamf expanded from 1,000 to 2,000 licenses in two months. The study also counts 208 Jamf employees actively creating and sharing reusable Claude Skills, and it names HR, Legal and Enterprise Transformation among the groups those employees came from. One Skill at Jamf, for example, was a monthly policy review built for HR. These numbers describe a single company's rollout, and she can present them to her committee as Jamf's experience.